Someone who reads a single message from an unattended rotation handoff should still get the whole picture. Routine handoff runs therefore attach at least one chart and always begin with the same four parts: window, counts, open items and needs-a-human. This fixed opening is the run-summary block, required by claude-tag-oncall, the oncall plugin for @Claude Tag in Slack, under its rule that unattended output stands on its own.